Planning a lab-results explainer for a diagnostics network, a developer writes two items on the launch checklist: get health-data coverage from Anthropic, and get Anthropic to discard every prompt immediately. She assumes the first is incomplete without the second.

One arrangement is enough. An organization that handles protected health information (PHI) with the Claude API should use HIPAA readiness and does not also need zero data retention (ZDR). The two work differently. Under Legacy ZDR, Anthropic does not store prompts or responses at rest after responding, except to comply with law or combat misuse. HIPAA readiness does not require immediate deletion; it applies a broader set of privacy and security safeguards, namely encryption, access controls, and audit logging that protect PHI throughout its lifecycle. She can drop the second item and pursue a signed Business Associate Agreement (BAA) and a HIPAA-enabled organization, using only eligible API features.